**Q: I saw "Discord Messages Skills" in the Claude marketplace. That's an official Discord product, right?**

No, it isn't. Discord Messages Skills by Automations.app is a plugin listed in the Claude marketplace, and it was built by Automations.app as a set of independent writing skills meant for use with Discord. Its listing states plainly that it is "Not affiliated with, sponsored by, or endorsed by Discord." The word Discord in the name tells you which platform the drafts are written for, not who made or approved the plugin. The developer is the company named in the title, Automations.app.